The research group that Dr. Okafor manages is closing its project, and he plans to remove its Claude Console organization on Friday. A postdoc mentions that she might want some of the group's material from it next semester and suggests asking Anthropic to bring it back then.

That plan would fail. Deleting a Claude Console organization cannot be reversed after seven days, and next semester is well past that window. Any necessary data should be backed up before the deletion takes place.

Dr. Okafor, who is a Console Admin and therefore allowed to request deletion, should ask each member what they need to keep and see that it is saved first. After the backup is done and the members have been notified, he can open platform.claude.com/settings/organization and click "Delete organization." Within the first seven days, Anthropic's Support team can still restore the account data.